**Every CA is in use and space is needed**

When all unrevoked certificate authorities (CAs) on a Claude Enterprise MCP tunnel turn up on your in-use list, nothing may be revoked. Free a slot by removing a cluster or host that is alone in using its CA. Single-install tunnels, and tunnels where no cluster or host qualifies, go to your Anthropic account team. Only a CA absent from the list is revoked, by an Owner or Primary Owner. Research preview tunnels are covered from release 3.0.0. The comparison uses the entries under **Certificates** on the tunnel's page.